**Finding prices, history and options data**

Since retiring from pharmacy work, Tom has been studying options in the evenings. He has a Questrade brokerage account and wants to look at quotes, past market data, and the option contracts and expiry dates for a stock while he talks with Claude.

The Questrade MCP server, offered through the Questrade plugin in the Claude marketplace, lists four tools for market data. A tool here is a named operation that the server makes available to Claude. For quotes there is `get_quotes`, and for history there is `get_historical_data`. Two more are about options: `get_option_chain` and `get_option_expiries`.

The listing says the plugin lets a user get real-time market data through conversation, so Tom can ask in ordinary words. He connects Claude to his account by choosing "Add to Claude" on the Questrade marketplace page.